**Calls arrive every 20 minutes by day and every four hours by night. Which cache lifetime?**

Treat those as two different cases. With Claude prompt caching, the TTL (time to live) is how long a cached prefix lasts. Once the gaps between calls run past five minutes, you have two options: the 1-hour TTL, or a keep-alive that keeps the cached prefix warm between real calls. Your daytime traffic, at 20 minutes apart, is the kind of spacing these options are meant for. The overnight traffic is a different matter, because a 1-hour TTL doesn't reach calls that are hours apart. Switching it on will not produce cache reads for requests spaced four hours from each other.